**Getting the agent to fetch a link that my own tool returned**

*New to this. I'm on the Claude Managed Agents beta with async tools enabled. My custom lookup tool hands back a URL, and the agent really needs to read that page. What do I do?*

There are two steps, and the order matters. First, inspect the URL in your own application and make sure it is one that you expect. Second, pass that URL into the session by sending it in a `user.message` event.

The extra step exists because, with async tools, a URL that arrives in a custom tool's result might not be treated as a URL that appeared in the session. Web fetch itself is supported alongside async tools, so this rule about URLs in results is the part to plan for.